**Q: I'm reviewing a pull request that adds late tool results to our Claude Messages API agent, and I see no beta header anywhere. Did the author forget one?**

Nothing is missing there. Async tools need no beta header of their own. The feature lets an application answer a slow call right away and send the real result later, and it's driven by the request body.

Check these points in the pull request instead. The wait tool, `{ "type": "wait_20261101", "name": "wait" }`, should be declared in `tools`. The slow call should first be answered with a `tool_result` block whose `status` is `"running"`, and a later `tool_result` block with the same `tool_use_id` should carry the outcome. Platform availability is a separate question from headers, so confirm it for the platform that you use.